Adaptive thinking makes the thinking block an optional part of a Claude API response. Claude decides afresh on every request whether to reason, a factual question can come back with no thinking block, and no effort level (the main control over how readily Claude thinks) guarantees one. Application code therefore has to handle both shapes. In Python, checking each block's type works whether or not thinking is present:

```python
for block in response.content:
    if block.type == "text":
        print(block.text)
```